**Memory and past-chat search during a Claude model transition**

Memory and past-chat search are two Claude capabilities that Anthropic recommends when a user moves from a deprecated model to a newer one. The user enables memory and allows Claude to search past chats. With these turned on, a new model can be helped to learn the user's preferences and communication style and to adapt to them immediately. They are among several personalization strategies Anthropic suggests for smoothing model transitions.